# A conversation about shipping Claude without a key or a server

Two engineers discuss an iPhone app that uses Claude for Foundation Models, the beta Swift package that connects Claude to Apple's Foundation Models framework in the OS 27 betas.

**Mara:** We have no back end. What goes in the `auth:` parameter of `ClaudeLanguageModel`?

**Idris:** There are three choices. `.proxied` needs a back end of our own. `.apiKey` is for development only, because anyone can pull a key out of a released app. That leaves `.appAttest`.

**Mara:** What replaces the key?

**Idris:** Proof that the app is ours. Every installation uses Apple's App Attest service to show that it is a genuine, unmodified build of the app we registered. Anthropic answers with a short-lived access token, and usage bills to our workspace. It is available only when the app sends requests to the Claude API at `api.anthropic.com`.

**Mara:** How much attestation code do we write?

**Idris:** None. On the app's first use of Claude on a device, it requests a challenge from Anthropic, attests the device with Apple's `DCAppAttestService`, and trades the verified attestation for the token. The package does all of that, and it fetches new tokens as old ones expire.

**Mara:** What can a token do?

**Idris:** It can send messages and count tokens, and nothing else. It is scoped to our workspace and expires after 1 hour.

**Mara:** I want subscribers to get more requests than free users. Can the token tell them apart?

**Idris:** It can't. App Attest identifies the app, not the person using it, so the token carries no end-user identity. Per-user rules have to live in our app.